### Detecting a search that a message stopped (Python Agent SDK)

A message sent to Claude can stop a search that an agent is running. With Claude Code v2.1.354 or later, a Python Agent SDK application can detect this case from the tool output. Both the file-pattern tool `Glob` and the regular-expression tool `Grep` mark it by setting `stoppedByMessage` to True. Since the key is optional, read it with `.get()` instead of indexing.

```python
def was_stopped_by_message(output):
    return output.get("stoppedByMessage") is True
```